"This session can't be shared." is one of the messages Claude Code can show when sharing a cloud or Remote Control session by link fails. It indicates that the session is among those that can't be shared because they may hold content recipients shouldn't see. The refusal isn't a passing glitch, so selecting **Share** and trying again doesn't help.